**Relist plugin**

**Relist plugin** asks Anthropic's directory to bring back a plugin that was delisted, meaning removed from the listing with **Delist plugin**. The control is on the plugin's page in the developer portal at claude.ai/directory/manage. Selecting it sends a request and does not act as an instant switch. The directory may apply the request directly or send it to a reviewer, and the request can be declined.